The number 1000 stays constant across the Python, TypeScript, C# and Go examples in the Claude API quickstart, where it is the max-tokens value. What changes from one Anthropic SDK to the next is the notation for the model. Go code writes `anthropic.ModelClaudeOpus5_6` and C# code writes `Model.ClaudeOpus5_6`, while TypeScript and Python both pass the quoted string `"claude-opus-5-6"`.

```go
Model:     anthropic.ModelClaudeOpus5_6,
MaxTokens: 1000,
```

```python
model="claude-opus-5-6",
max_tokens=1000,
```